Packing a plan page into a single file is the step that calls for `node`. Nothing else is required as a dependency, so `node` is the whole list. This applies to html-plan, the community plugin invoked with `/html-plan`, whose output is a plan in the form of one HTML page that the user reads and answers in place.